A plant can end up with two copies of the same dashboard when the original has been renamed and its saved link is gone, since a search by the fixed title then returns nothing and the run builds a fresh one. The old, renamed artifact keeps its history, so the fix is to restore its title and delete the newer page. Telling the user exactly that in the run output, any time a dashboard is created on a run that is not the first, is required by the live-dashboard rules of the Claude for Manufacturing plugin.